To try out a furniture-catalog assistant before launch, a developer points its page reader at the copy of the shop on his laptop (`localhost`) and at the office server (`catalog.internal`). He also adds `co.uk`, hoping to allow British sites in general. Claude Managed Agents answers the agent update with a 400 `invalid_request_error`.

All three entries are names that `allowed_domains` and `blocked_domains` reject for the `web_search` and `web_fetch` tools. The rejected names are:

- `localhost`
- single-label names such as `intranet`
- bare TLDs and registry suffixes such as `com` and `co.uk`
- hosts ending in `.localhost`, `.local`, `.internal`, `.localdomain` or `.invalid`

Both web tools run on Anthropic's servers in `cloud` and `self_hosted` environments alike. The developer removes the local names and replaces `co.uk` with the individual retailers' domains, up to 64 per list.